# Response fields that the Admin API drops in version `2026-10-21`

The Claude Admin API, which manages an Anthropic organization under `/v1/organizations/*`, shapes some responses according to the API version of the request. In version `2026-10-21`, several responses omit a field that they used to carry and supply the information under a new one. The request still succeeds and no error mentions the missing field. Newer SDK and `ant` CLI releases send `2026-10-21` by default, so upgrading to one of them is enough to change what existing code receives.

**Role-based access control (RBAC).** Three resources, available to Claude Enterprise organizations, are affected. A group returned by create, list, retrieve or update has `role_ids` where it had `roles`. The group member operations list, add and remove give `rbac_group_id` in place of `group_id`. A role returned by list or retrieve has `display_name` rather than `name`.

**Rate limits.** Listing organization or workspace rate limits, and setting a workspace's limits, produce responses in which `group_type` has become the nested `group.type`. Only the response changes: the query parameter is still spelled `group_type`.

**Claude Enterprise Analytics.** In per-user usage and cost reports, the address is at `actor.email_address` and `actor.email` is gone. Activity summaries arrive under `data`, and the `summaries` field is no longer present.

| Read on `2026-10-21` | Replaces |
| --- | --- |
| `role_ids` | `roles` |
| `rbac_group_id` | `group_id` |
| `display_name` | `name` |
| `group.type` | `group_type` |
| `actor.email_address` | `actor.email` |
| `data` | `summaries` |

API key responses also change, from `workspace_id` to `scope`, and there the values differ as well as the name.